Merge Organizations is the option that lets a Claude Team or Enterprise organization invite other organizations to join its parent organization, the entity storing single sign-on (SSO) settings, and share its SSO configuration. The option is available only on Claude (claude.ai). Claude Console organizations can't initiate a merge and must be invited by a Team or Enterprise organization. After a merge, a Console organization gains access to the Identity and access page in Organization settings, where SSO and provisioning settings are configured.